Before building a skill for Claude, an author needs a clear picture of how people will actually use it. Two kinds of examples supply that picture: ones the user provides directly, and generated ones that user feedback has validated. Gathering them still pays off when the skill already exists, and the only reason to leave this work out is that usage patterns are already clearly understood. The skill-creator guide, bundled with the plugin-dev plugin in anthropics/claude-plugins-official, makes this Step 1 of its Skill Creation Process.